**Change requests declined: Security posture detection rules**

Our security information and event management (SIEM) system runs rules adapted from Anthropic's samples against Security posture activities from the Compliance API Activity Feed. The requests below were reviewed and declined.

**CR-1. Discard activities with an unlisted `control`, `action`, or `status`.** New values can appear in any of these fields. A new `action` value can record an acceptance, so filtering to today's values could throw one away. We keep activities whose values no rule lists.

**CR-2. Detect automatic changes from `actor.service`.** That field's values can grow as well. Automatic changes are identified by `actor.type`.

**CR-3. Shorten the accepted-risk rule to two lines.** The request removed the last line of this query:

```
type == "org_security_control_attestation_updated"
AND status == "accepted_risk"
AND actor.type != "system_actor"
```

Without it, automatic changes match too. An attestation that ended on its own (`lapsed`) retains its `status`, yet it is not an acceptance. The rule for `control_failed` keeps the clause for the same reason.

**CR-4. Page on-call when an expected attestation activity is missing.** A gap in our store proves nothing: the activity may be late, or the change may be of a kind the Activity Feed does not record. Rules fire on stored activities only. The requester's underlying concern is handled by a different check, which compares stored activities with current Security posture results.

**CR-5. Maintain the attestation-manager allowlist by email.** `actor.email_address` is the address a person had when the activity was recorded. The list, `allowed_user_ids`, continues to hold `user_id` values and is matched against `actor.user_id`.